`unix:///tmp/swa-agent/public/api.sock` and `unix:///run/swa-agent/api.sock` are the two values of `SPIFFE_ENDPOINT_SOCKET` for Idira Secure Workload Access (SWA). The first is for Kubernetes, and the second is for VMs and bare metal. The variable tells a SPIFFE client library where the SWA Agent is, so that a token provider function can fetch the JWT-SVID identity token for the Anthropic SDK.

```bash
export SPIFFE_ENDPOINT_SOCKET="unix:///run/swa-agent/api.sock"
```

Restrict the processes allowed to reach this socket. Whoever can fetch the workload's JWT-SVID can call the Claude API as that workload.